# Troubleshooting: a computer use estimate comes in thousands of tokens too low

**Problem.** A computer use agent on Claude Sonnet 5 declares `computer_toolset_20260801`, the bash tool and the text editor tool `text_editor_20250728`. The budget assumes about 1,200 tokens of tool overhead, yet the first request reports far more input tokens before any screenshot is taken.

**Check 1: which version do the assumed figures describe?** A number near 1,200 matches the earlier tool versions, `computer_20251124` and `computer_20250124`. Those add 466–499 tokens to the system prompt and about 735 input tokens for each tool definition, as measured with `computer_20250124`. Neither figure applies to `computer_toolset_20260801`.

With default members, the toolset adds about 4,590 input tokens on Claude Sonnet 5 and about 4,520 on the other supported models. That amount covers both the member definitions and the tool use system prompt.

**Check 2: are the companion tools counted?** Bash and the text editor have token costs of their own when used alongside computer use. The text editor is billed at the model's standard input and output rates, and its definition adds 974 input tokens on Claude 4.7 and later models and Claude Mythos Preview, or 745 on Claude 4.6 and earlier models. The bash definition adds 325 and 244 tokens for those same two groups.

**Corrected estimate for Claude Sonnet 5:**

| Declaration | Input tokens |
| --- | --- |
| `computer_toolset_20260801` | about 4,590 |
| `text_editor_20250728` | 974 |
| Bash tool | 325 |
| Total | about 5,889 |

**Reducing it.** If the agent can work without the `zoom` member, disable it with `configs` to remove about 410 tokens, which brings the total to about 5,479.